**Our gateway wants HTTP headers that rotate. I was going to commit a Claude Code setting for that to the repo's `.claude/settings.json` so everyone gets it. Which key is it?**

The key is `customHeadersHelper`, which has Claude Code generate rotating HTTP headers for a gateway by using your own command. The project file is the wrong place for it, though. Claude Code accepts `customHeadersHelper` only in user settings (`~/.claude/settings.json`) or in managed settings, the ones your organization deploys. Neither the project file `.claude/settings.json` nor the local file `.claude/settings.local.json` is a valid home for it.

That leaves two routes for a team. Each developer can add the key to their own user settings, or an administrator can deploy it through managed settings.